After switching a report generator from Claude Haiku 4.5 to Claude Sonnet 5.5, a data engineer at a shipping company finds that short reports still work while long ones fail with a 400 error. The failing call is the follow-up that hands Claude its own unfinished text so that it keeps writing.

That follow-up is an assistant prefill: a Claude API request whose last message has the `assistant` role. All current models return a 400 for a request that ends this way, namely Claude Opus 5.5, Claude Sonnet 5.5, Claude Fable 5.1 and Claude Haiku 5.5. Moving to another current model will not clear the error, since only the legacy Claude Haiku 4.5 accepts the technique.

On Claude Sonnet 5.5 she can raise `max_tokens`, which current models accept up to 128K output tokens. If a report is still cut off, she continues with a new user turn such as "Continue exactly where you left off."